At an online events company, one developer wants attendees to join a Zoom call right inside the event page, with the flow adjusted to suit the site. Her teammate wants a program that sits in on sessions and handles what is said while it happens. Both bring their tasks to Claude.

With the partner-built Zoom plugin from anthropics/knowledge-work-plugins, both can begin at `/start`, and the routing table in that entry skill sends them to different places. A request to embed or customize a Zoom meeting flow goes to the `build-zoom-meeting-app` skill, which builds an embedded or managed Zoom meeting flow; that covers her event page. A request to build a bot, recorder or real-time meeting processor goes to the `build-zoom-bot` skill, which is where her teammate's session-processing program belongs.